**Some models normally require data retention. Where do I check whether one of our Enterprise Frontier Safeguards customers is cleared to use them?**

Look at `data_retention_exemption`. It is one of four features listed in `programs.efs.features`, the part of a Claude Platform user profile that says what a customer's Enterprise Frontier Safeguards (EFS) approval covers. This feature lets the customer's traffic use models that normally require data retention.

Retrieve the profile with `GET /v1/user_profiles/{id}` and read the entry, whose `status` is either `active` or `inactive`:

```json
"data_retention_exemption": { "status": "active" }
```

Check this entry itself instead of inferring it from `programs.efs.status`, because a feature can be `inactive` while the overall status is `active`. Listing profiles won't help, since a list returns `programs.efs` as `null`.